**There are two plugins in my Claude account that I never added. I could switch one off, but the other won't turn off or go away. Why?**

On Team and Enterprise plans, your organization can install Claude plugins for you, and it has two ways of doing so:

- **Installed by default**: the plugin shows up in your plugins list at claude.ai/customize/plugins/yours without you adding it, and you're free to turn it off.
- **Required**: the plugin is installed and stays on all the time. You can't turn it off or remove it.

If you're on one of those plans, the one you switched off fits installed by default, and the one you can't change fits required.